The `--resume` flag of Claude Code, Anthropic's agentic coding tool, became lighter on memory in version 2.1.30. Anthropic's changelog reports a 68% reduction in memory usage for users with many sessions. The saving came from replacing the session index with lightweight stat-based loading and progressive enrichment.